An insurance-quote chatbot team tracks progress on Anthropic's investigation requests with a home-made habit: when a reviewer picks one up, they move its file into an "in progress" folder and add their name to the JSON. Some of those requests never show as closed.

The habit conflicts with how Enterprise Frontier Safeguards (beta) maintains a Safety Case, its request to investigate a set of messages. On Amazon S3, the file sits at `review-cases/<id>.json` in your Case bucket, and Anthropic updates it in place, for example when the case closes. If Anthropic can't find a valid file, it doesn't write a closed one.

Never move or edit a Safety Case file, and don't delete it while `status.type` is `open`. Track assignments in your own ticketing tool, and put the team's answer in a response file under `review-responses/`.